**I point Claude Code at our gateway with `ANTHROPIC_BASE_URL`. I figured I could declare the model's features with `ANTHROPIC_DEFAULT_OPUS_MODEL_SUPPORTED_CAPABILITIES` to get rid of a 400 about `adaptive`. Will that work?**

It won't. Claude Code's model configuration capability variables, which declare what a model supports, apply only to provider configurations such as `CLAUDE_CODE_USE_BEDROCK` and `CLAUDE_CODE_USE_VERTEX`. They don't apply behind an `ANTHROPIC_BASE_URL` gateway.

That `400` arises when the upstream model build doesn't accept adaptive reasoning. The remedy is to upgrade the gateway's upstream, or, on Claude Opus 4.6 and Claude Sonnet 4.6, to set `CLAUDE_CODE_DISABLE_ADAPTIVE_THINKING=1`. The capability variables do apply through a gateway when you use a provider route, for example Google Cloud's Agent Platform with `CLAUDE_CODE_USE_VERTEX=1`.